**Why imported tasks, plugins and skills start off**

After a user imported a Claude Desktop export in a third-party deployment, scheduled tasks, uploaded plugins and saved skills showed up switched off, while memory and the imported preferences applied immediately. Projects came across as well, and the user had to confirm the export belonged to them. This wider Import was a change to `claudeAiImport.enabled` in v4.23118.0, dated 2026-11-05.